**Do agents with an advisor keep working after going back from 0.20.0?**

*We attached session advisors to a few agents on self-hosted Claude Managed Agents 0.20.0. Now we need to redeploy the release we had before. Will the older server just ignore the advisors?*

It won't ignore them. The old release can't start sessions for an agent that has a session advisor. Go through your agents and remove the advisor from every one that has it.

Timing matters here: make the change while 0.20.0 is still running, ahead of the outage in which you stop the new release and deploy the old one. It belongs to a set of cleanups for features that the earlier release lacks, all done before the redeploy begins.